**Is there a concrete example of RileyBot helping a student with a learning disability?**

There is one in Anthropic's case study on RileyBot, the K-12 learning assistant that runs on Claude. A student with dyscalculia, a math learning disability, struggled with a concept until RileyBot explained it using building blocks instead of numbers. The student is quoted as saying, "my teacher's been trying to explain this to me for a month, but this is the first time I've understood it." The case study offers the story as an illustration of the personalized support the platform provides.